**Q: I went looking for a Claude Code conversation from about two months ago and it's gone. I assumed they were kept forever. What happened?**

Claude Code doesn't keep transcripts indefinitely. The default retention period is 30 days, and the saved transcript files age out under its retention sweep rules. For a two-month-old conversation, that cleanup is the likely cause.

To get a different period, set `cleanupPeriodDays` in `settings.json`. Archiving a session in the session picker won't protect it: archiving hides the session from the list, and Claude Code still deletes its transcript under the same sweep rules. If you want a readable copy of a particular conversation, run `/export` inside it and save it as a plain-text file.